A workflow run in Claude Managed Agents (beta) is what an agent starts when it uses dynamic workflows, and it handles work with many pieces. Its cost comes from its participants, since every agent in the run uses tokens. For that reason runs should be reserved for tasks that need them. Simple agents should have workflows off, which on the `multiagent_20261001` type takes an explicit value because the default is enabled:

```
workflows: {"type": "disabled"}
```